# Design note: change control for prompts in Managed Agents

## Context

Managed Agents treats an agent's prompt as a versioned resource on the server. A prompt can therefore be evaluated and promoted separately from application code, either through update runs or by changing a version number in config. Four operations cover the whole cycle: create the agent, update it to produce a new immutable version, pin sessions to a version, and re-pin them to promote or roll back.

`agents.update` has no built-in approval workflow, and any key in the workspace can call it. Review has to be placed somewhere else.

## Decisions

**Production callers pin an explicit version.** In the Anthropic Python SDK, `client.beta.sessions.create` accepts two forms of `agent`:

```python
agent=AGENT_ID                                         # latest version
agent={"type": "agent", "id": AGENT_ID, "version": 1}  # exact version
```

A caller using the bare ID picks up a new prompt on its very next session. With the pinned form, new versions stay out of production's sight until one is promoted.

**Review applies to the pinned number.** Creating v2, v3 or v10 is exploratory work, and those versions sit on the server with no traffic. The reviewed change is the config update that tells production callers which version to pass. That number is the gate for prompt changes.

**Higher-stakes agents get a partial rollout.** Before full promotion, a fraction of traffic goes to the new version and its results are compared with the current one. Used this way, agent versioning works as a feature flag.

## Consequences

Promotion needs a config change and no edit to production code, and all runners pick the change up. The normal review process stays in place for the step that affects users.